**Cloud sessions in Claude Desktop: managed settings**

Cloud sessions are Claude Code sessions that a user can start from Claude Desktop's Code tab and that run on Anthropic-managed VMs. They receive server-managed settings, which an organization pushes remotely through the admin console. Managed settings files deployed to users' devices don't reach them, since the session isn't running on the device. Sessions routed to a self-hosted environment follow additional rules.